**Reaching an internal site from the Claude tab**

A site whose name leads to an address on the organization's private network isn't opened by the public web pages entry, `{ "host": "*", "tools": ["WebFetch"] }`, in Claude Desktop 20.3155.0 or later on third-party (3P). Adding the host by name to the allowlist fixes that. Listing doesn't help for a private IP address, a single-word name like `wiki`, or a name with the ending `.internal`, `.local`, `.lan`, or `.intranet`; the Claude tab rejects those regardless. The tool applying these refusals is Web Fetch, and the allowlist is `allowedEgressHosts`.